`output_config.effort` controls how deeply Claude Opus 5.6, Claude Sonnet 5.6 and Claude Opus 5.5 think. These models always have thinking on and reject thinking budgets, so effort is the Claude API setting used for depth. Its default on the three is `medium`, whereas Claude Opus 5 defaults to `high`. In the Ruby SDK:

```ruby
client.messages.create(
  model: :"claude-opus-5-6",
  max_tokens: 16000,
  output_config: { effort: "high" },
  messages: [{ role: "user", content: "Solve: 27 * 453" }]
)
```